**`web_fetch_result` fields**

The `web_fetch_result` block holds what the web fetch tool retrieved in a beta Claude Messages API response (`POST /v1/messages`), nested inside a `web_fetch_tool_result` block. It has three data fields. `url` is a string. `retrieved_at` is an ISO 8601 timestamp recording when the content was retrieved, and it can be null. `content` is a block whose `type` is `document`.